Brief-section-drafter, the brief-drafting skill in Anthropic's claude-for-legal litigation-legal plugin, instructs Claude to take on the other side's best counterargument when writing an argument section. Hiding from that counterargument is ruled out. The skill gives its reason in these words: "a brief that ignores the obvious counter is a brief the judge doesn't trust." The target is the opponent's strongest point, which the draft is meant to address.